A field inspector asks Claude to pull up yesterday's mail and gets `AADSTS53003`. A colleague making a similar request sees `AADSTS53000`.

When Claude calls Microsoft 365 through the Microsoft 365 connector in Claude Desktop (Claude for Government), either code means a Conditional Access policy requires a compliant or managed device. Sign-in fell back to the browser because brokered sign-in (through the operating system's account picker) was unavailable, or the device does not satisfy the policy's grant control.

The administrator first meets the brokered sign-in requirements for the platform. For example, a Windows device must be joined or registered to Entra ID. Next, she confirms the device satisfies whichever grant control applies: marked compliant, or hybrid joined. The member restarts Claude Desktop and, if the error returns, selects **Disconnect**, then **Connect**.